Years of editing in one particular program have trained Ingrid's fingers, and as an embedded systems engineer she dislikes relearning keys for every new tool. She wanted Claude Code, the agentic coding tool she runs in her terminal, to respond to key presses of her own choosing.

Claude Code 2.1.18 added customizable keyboard shortcuts. To get started, a user runs this command inside Claude Code:

```
/keybindings
```

The feature let users configure keybindings per context, create chord sequences, and personalize their workflow. Per-context configuration means Ingrid's bindings are set for a given context and need not be one global list. Chord sequences were also available if she wanted them. Anthropic pointed users to further documentation at https://code.claude.com/docs/en/keybindings.